A support technician, Owen, keeps getting the same ticket from Windows developers: after a reboot, Claude Code can't start unattended tasks and reports `exited before it became reachable` on every attempt. His standing reply tells them to delete `~/.claude/daemon.lock`.

That manual step belongs to versions before Claude Code v2.1.257. On Windows, a stale `daemon.lock` file made every start of the background service fail until someone removed it, which blocked the background sessions managed in agent view, the research-preview screen opened with `claude agents`. Version 2.1.257 made the start recover by replacing a stale lock in two cases: the file was written before the machine last booted, or the process ID recorded in it had come to belong to a different process. Owen can update the affected machines to v2.1.257 or later and keep the deletion advice for Windows machines still on older versions.